What is the smallest file that gets Terraform talking to Claude Platform? A solo developer of a birdsong-identification app wants that skeleton working before she defines a single agent.

For the Anthropic Terraform provider, which is in beta and needs Terraform 1.11 or later, she starts in an empty directory and saves this as `main.tf`:

```hcl
terraform {
  required_providers {
    anthropic = {
      source = "anthropics/anthropic"
    }
  }
}

variable "organization_id" {
  type = string
}

provider "anthropic" {
  organization_id = var.organization_id
}
```

The `terraform` block names the provider's only official address. The `variable` block declares a string input, and the `provider` block passes it along so that the configuration is pinned to one Anthropic organization. No manual download is involved: `terraform init` fetches the provider from the Terraform Registry. Resource blocks for environments and agents go into the same file afterward.